**Three checks before touching reasoning settings**

Does the interface display answers alone? Is their quality sufficient? Is their cost acceptable? With three yeses, a developer on the Claude API should stay with the default for thinking, Claude's step of working through a problem before replying. Under that default, Claude thinks when the request calls for it and the thinking text is left out of the response. A remaining complaint might be that the identical reply should be written sooner, and the feature for that is fast mode.